**Worked example: a spindle failure still in progress**

This excerpt comes from the example in the claude-for-manufacturing plugin's downtime record contract (version 3). It shows part of what `breakdown-diagnosis` emits to `daily-production-report` while the technician has not finished.

```yaml
contract_version: 3
site: Fairview
asset_id: HAAS-VF4-02
asset_id_verbatim: "Haas VF4 #2"
started_at: 2026-09-08T09:12:00-04:00
ended_at: null
duration_minutes: null
production_day: 2026-09-08
source_system: breakdown_diagnosis
source_ref: "diagnosis/2026-09-08/HAAS-VF4-02"

diagnosis_ref: "diagnosis/2026-09-08/HAAS-VF4-02"
leading_cause: "Spindle bearing failure, accelerated by coupling misalignment"
leading_cause_confidence: medium
cited_work_orders: ["LMB-14022", "LMB-13781"]
safety_flagged: false
safety_reason: "none of the safety triggers shown"
pm_adjustment_proposed: true
```

All eight required stoppage fields are present: `contract_version`, `site`, the normalized `asset_id` with its verbatim partner, `started_at`, `production_day`, `source_system` and `source_ref`. The `-04:00` offset satisfies the ban on naive timestamps, and `production_day` follows the cross-midnight rule.

Because the machine is still down, `ended_at` is null and so is `duration_minutes`. A zero is never computed here, since it would rank this ongoing outage last in a log sorted by minutes. The contract calls this `absent-is-not-zero.md` applied to one field.

Five optional diagnosis fields appear. `diagnosis_ref` points to the ranked diagnosis, and `leading_cause` states the top-ranked candidate as text. Its confidence is `medium`, chosen from `high`, `medium` and `low` and never given as a bare percentage. `cited_work_orders` names the maintenance work orders behind that cause, and `pm_adjustment_proposed` records that a PM plan change was drafted.

`safety_reason` is required when `safety_flagged` is set. With the flag false, it reads "none of the safety triggers shown". Otherwise it would state which trigger from "What counts as a safety implication" in the `breakdown-diagnosis` SKILL.md applies, with its evidence.